Marcus is a recruiter who spends his day in Chrome, signed in to a job board and his agency's candidate system. He wants Claude to help on the very listing he is reading, without opening the site somewhere else and logging in again.

The fit is Claude in Chrome, a browser extension. With it, Claude works on the page that Marcus already has open in Chrome and uses the accounts he is already signed in to. The setup cost is the extension: his organization deploys it, or it is installed on his machine. That differs from Claude's built-in browser, which runs in the desktop app's side panel and uses only accounts signed in or imported there. On Team and Enterprise plans, the organization turns Claude in Chrome on or off at `https://claude.ai/admin-settings/browser-extension`.